# Troubleshooting: a CLAUDE.md import doesn't load in Claude Code

**Symptom:** A CLAUDE.md file (the instructions file that Claude Code reads at session start) references another file with `@path` import syntax, but the imported content is missing. Work through these causes.

**Backslashes between folders on Windows.** Import paths on Windows need forward slashes. A path whose folders are separated with backslashes isn't loaded. Write it like this:

```text
@C:/Users/me/docs/api-conventions.md
```

**Spaces or quotes in the path.** Each space needs a backslash in front of it. Quotation marks don't work: a quoted path isn't imported at all, whether or not its spaces are escaped.

```text
- API conventions @Design\ Docs/api-conventions.md
```

**The path is formatted as code.** Claude Code skips Markdown code spans and fenced code blocks when it parses imports. A path inside backticks stays literal text. Remove the backticks or move the line out of the code block.

**The wrong base directory.** A relative path is resolved from the file that contains the import, not from the working directory.

**Too much nesting.** Imported files can import further files, but only to a maximum depth of four hops.

**A declined approval.** An import in a project-level memory file counts as external when its path resolves outside your working directory. The first time you start an interactive terminal session in such a project, Claude Code shows a dialog that lists the external files, as protection against files that other people commit to a shared project. Declining leaves those imports disabled, and the dialog doesn't come back.